Devices, personnel, personnel groups, policies, requirements, risk registers and workspaces in the Drata platform each have a dedicated list tool in the Drata plugin for Claude. In that order, the tools are `Drata_listDevices`, `Drata_listPersonnel`, `Drata_listPersonnelGroups`, `Drata_listPolicies`, `Drata_listRequirements`, `Drata_listRiskRegisters` and `Drata_listWorkspaces`. These seven come in addition to the plugin's list tools for evidence and vendors on the Claude marketplace.